**A Terraform login can read agents but the API refuses changes**

If you signed in as yourself and the Anthropic Terraform provider reads your Claude Managed Agents agents, deployments, vaults, vault credentials and environments but can't create, change or destroy them, check your role. Logins on the Claude API carry the role of the person who signed in, and roles such as user or billing give read access only to these resources. Making changes takes developer or higher, either in the organization or in the login's workspace. Workspace Limited Developer satisfies the requirement within that workspace.